IT recovered a recruiter's old assistant conversations on her Windows PC, and they all show up again in Outlook. Her notes on tone and her standing directions are still blank, so she reopens the ticket as half-finished.

The recovery did everything that it can do. Restoring the earlier Claude for M365 store on Windows brings back only the add-in's IndexedDB databases: chat history, uploaded skills, and its other databases. Settings live elsewhere, in the browser's local storage. They include the text in the Instructions field and, in Outlook, the Writing style field.

The restore leaves the current local storage as it is. Any settings that she entered since the update stay. The earlier ones she enters again herself under **⋮ > Settings**, from a copy if she kept one.